**Theme-constraint prompts**

A theme-constraint prompt, shown in the Claude Cookbook guide "Prompting for frontend aesthetics" (October 21, 2025), locks Claude into a specific aesthetic. It suits cases where theming should stay consistent across multiple generations. The prompt is appended to the base system prompt after a blank line. In the guide's Python example, `BASE_SYSTEM_PROMPT` holds the frontend-engineer instructions, `SOLARPUNK_THEME_PROMPT` describes a Solarpunk look, and the helper `generate_html_with_claude` streams HTML from `claude-sonnet-5-5` and saves it:

```python
generate_html_with_claude(
    BASE_SYSTEM_PROMPT + "\n\n" + SOLARPUNK_THEME_PROMPT,
    "Create a dashboard for renewable energy monitoring",
)
```